**Q: Minimal Python example of registering a hook for Bash calls?**

In the Python Claude Agent SDK, wrap your callback in a `HookMatcher`, list it under the event name in the `hooks` dictionary of `ClaudeAgentOptions`, and pass the options to `ClaudeSDKClient`. Then send the prompt with `client.query()` and read messages from `client.receive_response()`.

```python
import asyncio
from claude_agent_sdk import ClaudeSDKClient, ClaudeAgentOptions, HookMatcher


async def my_callback(input_data, tool_use_id, context):
    return {}


async def main():
    options = ClaudeAgentOptions(
        hooks={"PreToolUse": [HookMatcher(matcher="Bash", hooks=[my_callback])]}
    )

    async with ClaudeSDKClient(options=options) as client:
        await client.query("Your prompt")
        async for message in client.receive_response():
            print(message)


asyncio.run(main())
```

`PreToolUse` fires on a tool call request, and the `"Bash"` matcher is the pattern tested against the tool name. Returning an empty dictionary makes no decision, so normal permissions apply.